An administrator who dropped a model from the list, and then finds that scheduled tasks relying on it have moved to a substitute, can undo the move by adding the model back. Once the model is listed again, each scheduled task that had it as its own model returns to it. This applies to Claude Desktop on third-party (3P) 20.10192.0 or later, where administrators list models in `inferenceModels`.